The `timeout=` argument passed to `Sandbox.create` determines how long Modal keeps a sandbox running, according to the Modal hosting guide for the research agent in Anthropic's claude-cookbooks repository. Modal does not probe the agent's `GET /health` liveness endpoint. If the server inside the sandbox dies, the sandbox stays up, and requests keep failing until the timeout expires and reaps it.